A ski resort's snow report generator is moving from Claude Platform to Claude Platform on AWS. The developer leading the move lists everything that could change and reaches the question of how long Anthropic's encrypted request data is kept in the resort's bucket.

That limit carries over unchanged. Under Enterprise Frontier Safeguards (EFS), which is in beta, the encrypted data is called Sealed Safety Data and covers prompts, responses, and model reasoning in Anthropic's encrypted format. Its retention period on Claude Platform on AWS is up to 28 days after the request is sent. Claude Platform has the same limit, and so does Claude Models on Google Cloud (Anthropic managed). In the migration list, the developer can mark the retention period as "up to 28 days from the request" both before and after the move.